`description` has to clear two bars in an Agent Skill's `SKILL.md`, where it is a required YAML frontmatter field. The first bar is validation: the value can't be empty, can't exceed 1,024 characters and can't contain XML tags. The second is quality, which authors should check before sharing the Skill with others. A good value is specific, includes key terms, and covers both what the Skill does and when to use it. A value can meet every validation rule and still fall short on quality.